# Worked Example: Starting Raw Recording in a Zoom Meeting Bot

Suppose a bot built on the Zoom Meeting SDK should capture meeting audio and the active speaker's video as soon as it is inside a meeting. The meeting-bots guide in the Zoom plugin for Claude (partner-built, anthropics/knowledge-work-plugins) handles this in one C++ callback:

```cpp
void onMeetingStatusChanged(MeetingStatus status, int iResult) {
    if (status != MEETING_STATUS_INMEETING) return;

    auto* recordCtrl = m_meetingService->GetMeetingRecordingController();
    if (!recordCtrl) {
        throw std::runtime_error("recording_controller_unavailable");
    }

    if (recordCtrl->CanStartRawRecording() != SDKERR_SUCCESS) {
        throw std::runtime_error("raw_recording_not_permitted");
    }

    SDKError err = recordCtrl->StartRawRecording();
    if (err != SDKERR_SUCCESS) {
        throw std::runtime_error("start_raw_recording_failed");
    }

    GetAudioRawdataHelper()->subscribe(new AudioRawDataDelegate(), true);

    IZoomSDKRenderer* renderer = nullptr;
    createRenderer(&renderer, new VideoRawDataDelegate());
    renderer->setRawDataResolution(ZoomSDKResolution_720P);
    renderer->subscribe(activeSpeakerUserId, RAW_DATA_TYPE_VIDEO);
}
```

The first line discards every status except `MEETING_STATUS_INMEETING`. Three guards follow, each with its own error. A missing recording controller throws `recording_controller_unavailable`. A result other than `SDKERR_SUCCESS` from `CanStartRawRecording()` throws `raw_recording_not_permitted`, so the start call is never attempted without that check passing. A failed start throws `start_raw_recording_failed`.

Subscriptions come only after recording has started. A delegate here is an object whose callbacks receive the raw data. Audio takes one call, which passes an `AudioRawDataDelegate` to the audio helper. Video takes more setup: `createRenderer` produces an `IZoomSDKRenderer` tied to a `VideoRawDataDelegate`, the resolution is set with `ZoomSDKResolution_720P`, and the renderer subscribes to `activeSpeakerUserId` with `RAW_DATA_TYPE_VIDEO`.

When this callback succeeds, raw media is flowing but no playable MP4 exists. `StartRawRecording()` does not build one. The developer's code must persist the PCM audio and YUV video, or pass them through a post-processing pipeline of its own.